**Worked example: extracting and privilege-flagging events with `/chronology`**

Suppose counsel runs the `/chronology` skill from Anthropic's litigation-legal plugin (GitHub repository anthropics/claude-for-legal) on four documents and picks the privilege posture B-mixed, meaning that the documents are mixed or not yet screened. Only under that posture does each entry receive one of three flags: `priv: ok`, `priv: flag` or `priv: review`. The governing rule is never to silently decide that a subjective privilege test isn't met.

Step 3 of the skill recognizes five event types: emails, meetings, decisions, filings or pleadings, and external events such as a signed contract. One event per document is usual, though zero or several are possible.

1. **A filed complaint** yields one filing event. Filings are confidently non-privileged with no plausible privilege theory, so it gets `priv: ok`, as would regulatory correspondence, public documents, or counterparty communications without the client's counsel.
2. **An email to counsel** yields one email event marked `priv: flag`, the flag for confidently or likely privileged material such as work-product memos, privileged drafts and joint-defense material.
3. **A meeting summary recording three decisions, with mixed content,** yields several events. Uncertain cases default to `priv: flag`, whether the doubt comes from mixed content, a close dominant-purpose call or borderline litigation contemplation.
4. **A dated message with no sender or recipient metadata** gets `priv: review`, which is for cases where the call could not be made at all.

Entries from documents 2, 3 and 4 also carry `[SME VERIFY: privilege status]` inline so that counsel sees them in review. The skill reasons that under-flagging waives privilege, a one-way door, while over-flagging is a two-way door that counsel corrects, so it prefers the recoverable error.